**Need a complete claude.ai project inventory for tagging, idle ones too. Which endpoint?**

List projects in the Compliance API. It returns every project, including projects that nobody has used and deleted classic projects, so expect entries that no longer exist in claude.ai. Read each ID from the `id` field. The Compliance API must be turned on, and your key needs the `read:compliance_user_data` scope.

Be careful with that key: anything holding the scope can read every chat, file, and project in your organization. Put the scope on a separate key, not on the one that sets tags through the beta project tag endpoints (header `ce-project-tags-2026-10-09`). Fetch the IDs with one key and write the tags with the other.